**Warming the cache for adaptive thinking: which params?**

Copy them from your real traffic. On the Claude API, a pre-warm is a `max_tokens: 0` request that writes the prompt cache before users arrive, and for adaptive-thinking traffic it needs the same `thinking` and `effort` values as the real requests. This Python SDK example assumes production uses adaptive thinking at high effort; substitute your own values if they differ.

```python
client.messages.create(
    model="claude-opus-5-6",
    max_tokens=0,
    thinking={"type": "adaptive"},
    output_config={"effort": "high"},
    system=[{
        "type": "text",
        "text": SYSTEM_PROMPT,
        "cache_control": {"type": "ephemeral"},
    }],
    messages=[{"role": "user", "content": "warmup"}],
)
```

Both settings become part of the rendered prompt, which is why a mismatch can leave the warmed entry unused.